Changing who sits on a Zoom webinar's panel is done with Add panelists, Remove a panelist or Remove all panelists. Changing who is registered, and what they are asked, is done with Perform batch registration, Add a webinar registrant, Update registrant's status, Delete a webinar registrant or Update registration questions. The partner-built Zoom plugin in Anthropic's knowledge-work-plugins repository places every one of these APIs under the classic OAuth scope `webinar:write` and equally under `webinar:write:admin`.